**Q: How did Anthropic's incident response agent score on untrusted input and on the actions it could take?**

Jason Clinton, Anthropic's Deputy CISO, runs the agent through his four risk questions (untrusted content, actions, blast radius and observability) in "Zero risk isn't the job: a CISO's guide to agentic AI." For untrusted content, meaning anything an attacker could plausibly write or alter, the answer was none. The inputs were Anthropic's own logs and its own internal Slack, both inside the trust boundary. A prompt injection, where instructions are hidden in content the agent reads, would therefore require an insider or a compromised account rather than an anonymous attacker. For actions, the agent could read everywhere, while its writes were limited to new documents and Slack messages. It had no edits or deletes, no permission changes and no external endpoints.